A genealogy app offers nine functions for census records among several hundred in total. Its developer has two questions about on-demand lookup on `claude-opus-5-6`: who turns a match into a usable definition, and how many matches come back at once?

The API handles the first part with Claude Platform's tool search tool. It runs the search, returns matching tools as `tool_reference` blocks, and automatically expands those references into full tool definitions, so the application writes no expansion code. The expansion draws on the definitions sent in the request's `tools` array, which is why tools marked `defer_loading: true` must still be included in full.

On the second question, a search returns up to 5 matches by default. Claude can change that number by setting a `limit` in its search input. The variants `tool_search_tool_regex_20251119` and `tool_search_tool_bm25_20251119` are available on Claude 4.5 and later models.